**The worker has exited and something is still running**

Ending a worker isn't always enough on a self-hosted Claude Managed Agents server. When the worker runs outside a container or pod, work launched in a session can outlive both the agent's pause and the worker. Inside a container or pod, the same work lasts until the container or pod ends. In either setup, stop the sandbox. The work in question is the session's background processes.